`cli_project.zip` is the starter project for the MCP chatbot in the Claude Academy course "Claude with Google Cloud's Vertex AI". It is downloaded from the project setup lesson, extracted to a preferred development directory and opened in a code editor. Inside is a `README.md` file with detailed setup instructions. A second download, `cli_project_COMPLETE.zip`, holds the finished version of the command-line chatbot and is meant for checking your work.